# Worked Example: One Custom Tool Call, From Prompt to Exit

This example follows a Claude Managed Agents session (beta) driven by the Rust SDK. The agent has a custom tool, meaning a tool that your client executes. `session` already exists, and `run_custom_tool` is a function you write that takes a name and a `serde_json::Value` and returns a `String`.

```rust
use anthropic::types::beta::sessions::events::{
    BetaManagedAgentsAgentEvaluatedPermission as Permission,
    BetaManagedAgentsEventParams as UserEvent,
    BetaManagedAgentsStreamSessionEvents as Event, EventSendParams,
};

let events = client.beta().sessions().events();
let send = |event: UserEvent| {
    events.send(EventSendParams::builder().session_id(&session.id).events([event]).build())
};

let mut stream = events.stream(&session.id).await?;
send(UserEvent::user_message("How many units of part 7 are in stock?")).await?;

while let Some(event) = stream.try_next().await? {
    match event {
        Event::AgentCustomToolUse(call) if call.evaluated_permission == Some(Permission::Allow) => {
            let output: String = run_custom_tool(&call.name, &call.input);
            send(UserEvent::user_custom_tool_result(&call.id, output)).await?;
        }
        Event::SessionStatusIdle(idle) => {
            if idle.stop_reason.kind() != "requires_action" {
                break;
            }
        }
        Event::SessionStatusTerminated(_) => break,
        _ => {}
    }
}
```

1. **Subscribe.** `events.stream` comes first, because the stream carries nothing that happened before it was opened.
2. **Prompt.** The question is wrapped by `user_message` and delivered through `events.send`, which takes the session ID and a list of events.
3. **Execute.** Suppose an `AgentCustomToolUse` event arrives with the permission `Allow`. The client runs the tool with `call.name` and `call.input`, then returns the output under the call's ID.
4. **Stay or leave.** An idle event whose stop reason is `requires_action` leaves the loop running. Any other idle reason ends it, as does termination. Remaining event types fall to `_ => {}`.

The loop is deliberately partial. A complete client also handles the `Ask` and `Deny` permissions, refuses to run a call with any other permission, and skips calls that already have a result, since the server's result can arrive before the call. Among cloud platform clients, only `platforms::aws` and `platforms::google_cloud` have these methods.